The engineer at a flower wholesaler finished deploying the link to the cold-room inventory server, but the last step in claude.ai belongs to someone else. What should the handoff message contain?

With a Claude Enterprise MCP tunnel, an Owner adds the server as a custom connector. The engineer sends the connector URL, the authentication settings to choose and any OAuth client ID. The Owner then:

1. Opens **Organization settings > Connectors** in claude.ai, clicks **Add** or **Add connector**, and selects the custom connector option, choosing **Web** if asked for a type.
2. Enters the URL, checks or enters the name, and chooses the authentication settings.
3. Leaves **Tunnel OAuth configuration** off and clicks **Add**.

These steps may not apply if the OAuth authorization server is inside your network or its source-IP allowlist blocks Anthropic. Determine that case first, since some cases use a different procedure.